**Era Context: a personal finance plugin for Claude**

Era Context is a plugin in the Claude marketplace, presented under the line "Manage your personal finances using Claude." Its listing calls it "a secure place to manage your finances" and names four things a person can do with it: set up automations, fix overspending, figure out a portfolio, or tell Claude a goal and get their full financial life in context. These descriptions are the listing's own claims about the product.

The plugin's listing names 24 tools. Each tool name has two parts joined by a double underscore: a prefix that places the tool in a group, and a phrase that names an action. Six prefixes appear: accounts, billing, connections, insights, knowledge and transactions.

The three smallest groups show the pattern clearly. The connections group has a single tool, and the accounts group has two:

```
connections__connect_bank_account
accounts__list_financial_accounts
accounts__check_account_balance
```

Billing has three tools, two of which refer to plans by name:

```
billing__get_current_plan
billing__list_plans
billing__upgrade
```

Together these six tools make up a quarter of the total. The other 18 belong to the insights group (five tools), the transactions group (five tools) and the knowledge group (eight tools), which is the largest of the six. The listing gives the tools by name only, so a name such as `accounts__check_account_balance` is the guide it offers to a tool's purpose.